Starting over is the right repair for a CloudFormation stack that you created yourself, for this bucket, with an altered `RoleDigest`. In customer-owned Amazon S3 storage for Enterprise Frontier Safeguards (in beta), that mistake can make **Test setup** say Anthropic could not assume the verify role. Remove the stack, then the unused bucket (stack deletion leaves both the bucket and the KMS key behind), then any failed stack carrying the name from the Claude Console dialog's command. Redeploy with the dialog's own command and file. Confirm first: open the successfully deployed stack, look at `BucketName` under **Outputs**, and verify that **Created time** under **Stack info** equals your first deploy.